**Why not leave Claude Code on `max` effort all the time? More thinking means better code, right?**

That belief gets expensive. Effort controls how long Claude thinks in Claude Code, and at `max` Claude tends to overthink ordinary tasks. You pay more for the answer, and it may be no better than what `high` would have produced.

Keep `max` for a hard problem that you want Claude to work through without you. Hunting for a security vulnerability is a good example. For everyday feature work with a clear scope, the `medium` level that the default Opus runs at on most plans and providers is plenty, and you can switch levels with `/effort` in the session when a task calls for it.